The "bypass the system private window picker" dialog appears on macOS 15 (Sequoia) and later when running the computer-use-best-practices quickstart from anthropics/claude-quickstarts. It shows up the first time the agent takes a screenshot and roughly once a month thereafter. The dialog is a macOS-level reauthorization for legacy screen-capture APIs and is independent of the Screen Recording toggle in System Settings. The user clicks **Allow**.